The message builder in a drone-survey planner wraps everything in typed blocks. Its developer wants to tell Claude mid-chat that the battery model changed, and wonders whether operator notes need a special format.

They do not. A mid-conversation system message in the Claude Messages API is a `role: "system"` entry in `messages`, and its `content` is a plain string or content blocks, just as in a `user` or `assistant` turn. In block form, for `claude-opus-5-6`:

```json
{
  "role": "system",
  "content": [{ "type": "text", "text": "The drone now has a 40-minute battery." }]
}
```

A message holding `text`, `tool_addition`, or `tool_removal` blocks carries content (the last two belong to mid-conversation tool changes, which are in beta). Such a message must directly follow a `user` turn, or an `assistant` turn ending in a server tool result, and must either end `messages` or precede an `assistant` turn. Other positions return a 400 error.